A developer who calls Claude directly through the Claude API does not need to check a list of supported models before measuring a prompt, because every active model can be used for that purpose. Whether the request targets Claude Opus 5.6, Claude Fable 5.2 or Claude Haiku 4.5, its input size can be estimated before sending. The feature that provides this estimate is token counting, reached through the Messages API.